**How to prepare for the privacy-legal cold-start interview**

The privacy-legal plugin in Anthropic's claude-for-legal repository learns a team's practice through its `cold-start-interview` skill. Gathering a few things beforehand lets you answer its questions when they come.

**1. Collect the three documents.** The interview's opening has Claude ask to see your privacy policy, your standard data processing agreement (DPA), and one privacy impact assessment (PIA) that you think is good. The skill's reasoning is that these papers will teach it more than anything you say, so pick a PIA you are happy with.

**2. Work out which escalation details your setting calls for.** The questions differ by where you practice.

- *In-house.* Have the full escalation matrix ready. You will be asked to identify the general counsel or chief legal officer (GC/CLO), describe the data protection officer's reporting line, say at what point Security is brought into a breach, and explain when a matter goes to the business.
- *Midsize or large firm.* Know your approval chain, your billing thresholds, and the person who signs off above you.
- *Solo or small firm with no hierarchy.* No internal chain is needed, because the skill tells Claude to skip it. Think instead about when you would bring in a colleague or outside counsel. Your escalation table's "escalate to" column will show outside counsel or "no further escalation," and where applicable the DPA negotiation wording changes from "escalate to GC" to "consult outside counsel."

**3. Start the interview.**

```
/privacy-legal:cold-start-interview
```